An async Python application that sends many Claude API requests concurrently can switch the Anthropic Python SDK from its default HTTP backend, httpx2, to aiohttp. The first step is to install the package as `anthropic[aiohttp]`. Next, the `AsyncAnthropic` client is opened in an `async with` block, and its `http_client` argument receives an instance of `DefaultAioHttpClient`.

```bash
pip install "anthropic[aiohttp]"
```

```python
from anthropic import AsyncAnthropic, DefaultAioHttpClient

async with AsyncAnthropic(http_client=DefaultAioHttpClient()) as client:
    ...
```